**In Anthropic's Acme Insurance bot for Claude, does the sample quote conversation just state a price right away?**

It doesn't state a price at all. The quote exchange in the Python `EXAMPLES` string of Anthropic's customer support agent guide shows the step before a tool call. When the customer asks for a car insurance quote, the assistant replies with four questions:

```
1. What is the make and model of your vehicle?
2. What year was it manufactured?
3. Approximately how many miles have you driven?
4. What is the age of the primary driver?
```

The assistant then says it will use the quoting tool once the customer supplies the answers. Those questions line up with the required inputs of the bot's `get_quote` tool: `make`, `model`, `year`, `mileage`, and `driver_age`. The tool definition itself calculates nothing; it signals the application to run the calculation with Claude's arguments.